A research group uses an agent to assemble literature reviews, and its members often leave a session untouched for two weeks between rounds of edits. Their developer runs self-hosted Claude Managed Agents on Docker Compose and wants to know how long an unused session's files survive and where that period is set.

The setting is `CMA_SANDBOX_WORKSPACE_KEEP`, which lives in the deployment's `.env` file. It defines the idle limit for `/workspace` volumes, and its default is 7 days. A volume past that limit can be deleted at a check, which runs hourly or at a restart.

With the default in place, a two-week gap exceeds the limit, so this is the value for the developer to change. Pausing the agent isn't a substitute, since idle time can keep counting during a pause. The variable applies to Docker Compose; Kubernetes deployments have the setting `dispatcher.retentionDays`.